# Pre-merge checklist: changes to prompt assembly in a Go service on the Claude API

Use this list when a pull request touches the code that builds `tools`, `system` or `messages` for a request that uses prompt caching. Prompt caching reuses a previously processed prompt prefix, and it matches on exact bytes.

**1. Look for the edits that most often break caching that used to work.**
- A new dynamic field in the system prompt.
- A feature that rewrites conversation history.
- A tool list that is no longer deterministic.

**2. Do not count a successful response as proof.** A caching failure raises no error. Requests go through as before and the bill is higher. In production this is typically a regression: caching worked when it was written, a later change made every request miss, and months passed before anyone noticed.

**3. Read `usage` again for this change.** The response's `usage` fields are the only ground truth that caching works, so a check from initial setup says nothing about the new code.

**4. Confirm that a standing check exists.** An integration test or monitoring on the `usage` fields is preferable to a one-time look. The test sends one request twice and requires cache reads on the second response. Here `sendFixedRequest` is the team's own helper, which builds the request through the production assembly code:

```go
sendFixedRequest(t)
resp := sendFixedRequest(t)
if resp.Usage.CacheReadInputTokens == 0 {
    t.Fatal("second identical request read nothing from cache")
}
```

**5. Use the right accessor in sibling services.** C# spells the field as Go does, `resp.Usage.CacheReadInputTokens`. Java calls `.usage().cacheReadInputTokens()`, and PHP reads `$message->usage->cacheReadInputTokens`.